**Q: On Claude Pro, want Max. Steps?**

It takes four steps for an existing Pro subscriber:

1. Log in to your Claude account.
2. Select "Upgrade to Max."
3. Choose the usage tier you want, 5x or 20x.
4. Confirm the upgrade.

This route is one step shorter than the one for free users, who enter payment information between choosing a tier and confirming. For Pro users, entering payment details isn't among the listed steps. Max is a paid plan for individual consumers, and the Pro plan turns into Max as soon as the upgrade is confirmed.